**The `request` object in a FHIR Bundle entry**

`request` is the object found in each entry of a FHIR transaction or batch Bundle request. It holds a `method` and a `url`. In the examples of the `fhir-developer` skill, part of Anthropic's Claude for Healthcare plugin, a POST entry also includes a `resource`, whereas a GET entry consists of the `request` alone.

```json
{
  "resource": {
    "resourceType": "Observation",
    "status": "final",
    "code": {"coding": [{"system": "http://loinc.org", "code": "8480-6"}]}
  },
  "request": {"method": "POST", "url": "Observation"}
}
```

```json
{
  "request": {"method": "GET", "url": "Patient/123"}
}
```